A tutoring app for high-school physics gets easy unit conversions and hard multi-step problems through the same endpoint. Its developer has been guessing a fixed number of reasoning tokens for each kind of question and wants to stop.

On the Claude API, extended thinking lets the model reason before it answers, and the recommended form on Fable / Mythos 5/5.1/5.2, Opus 4.6+ and Sonnet 4.6+ is adaptive thinking. It takes the place of a fixed budget set through `budget_tokens`. In the Python SDK, the request carries `thinking={"type": "adaptive"}` and no token count for reasoning:

```python
response = client.messages.create(
    model="claude-opus-5-6",
    max_tokens=16000,
    thinking={"type": "adaptive"},
    messages=[{"role": "user", "content": "How long does a ball dropped from 20 m take to land?"}]
)
```

The tutor's table of guessed numbers can then be deleted.